**I've got a Rust struct and I want Claude's answer deserialized straight into it. Do I have to hand-write a JSON schema too?**

No. The Claude API's Rust SDK takes the schema from your type when you use structured outputs (responses that follow a JSON schema). Derive serde's `Deserialize` and `JsonSchema` from the `schemars` crate, then name the struct in `parse()`:

```rust
use anthropic::{
    Client,
    types::messages::{MessageCreateParams, MessageParam, Model},
};
use schemars::JsonSchema;
use serde::Deserialize;

#[derive(Debug, Deserialize, JsonSchema)]
struct ContactInfo {
    name: String,
    email: String,
}

#[tokio::main]
async fn main() -> anthropic::Result<()> {
    let client = Client::from_env()?;
    let question = MessageParam::user(
        "Extract the key information: John Smith (john@example.com)",
    );
    let params = MessageCreateParams::builder()
        .model(Model::ClaudeOpus5_6)
        .max_tokens(1024)
        .messages([question])
        .build();
    let response = client.messages().parse::<ContactInfo>(params).await?;
    println!("{:?}", response.parsed_output?);
    Ok(())
}
```

The SDK transforms the struct's schema and sends it as `output_config.format`. The deserialized value comes back in `parsed_output`, which you read as `response.parsed_output?`.